# Email to a new administrator: the Data retention page in the Claude Console

Hi Priya,

You asked how we allow Covered Models, the Claude models that require 30-day data retention unless an organization qualifies for zero data retention (ZDR). We have a Legacy ZDR arrangement, so we enable retention one workspace at a time, and the workspaces we don't touch keep Legacy ZDR.

Open `platform.claude.com/data-controls/retention`. Pick the workspace from the dropdown menu at the top before anything else. The option you want is **Standard data retention**, which is the 30-day setting. Colleagues elsewhere may describe it as **Anthropic managed**: some organizations, such as those approved for Enterprise Frontier Safeguards, see that name for it.

Please think through three points before you click.

1. The setting has no per-model scope. Everything the workspace sends, to Covered Models or to any other model, falls under 30-day retention.
2. The default workspace is a special case. Retention there can also cover requests from people who never chose a workspace, so a different workspace is the way to avoid retaining those.
3. Where a Business Associate Agreement (BAA) covers protected health information (PHI) only when ZDR is used, PHI must not pass through a workspace with 30-day retention.

After **Save**, a confirmation dialog box shows the terms that apply to data retention for that workspace. Review and accept them. Until you do, retention stays off, even though you saved.

To finish, reload the page and check that **Standard data retention** is selected for the workspace. At that point you can tell the developers that Covered Model requests from it will succeed.

Best,
Tomás